**Q: We're turning on Resumable Messages. I figure our existing stop-reason handler for Claude stays the same?**

Part of it needs to change. With Resumable Messages, a beta feature of the Claude Messages API, a single turn can span several requests. A request that enables the feature follows the Resumable Messages handling instead of the standard steps for five `stop_reason` values:

- `max_tokens`
- `tool_use`
- `pause_turn`
- `refusal`
- `model_context_window_exceeded`

Standard steps such as raising `max_tokens` after a cutoff, or sending the assistant content back after `pause_turn`, describe requests without the feature. Your handler should also expect the beta value `server_timeout` on resumable requests. It marks a truncated response, and you resume the turn if `stop_details.resumption` has the type `available`.